For a plugin to end up in the shared library of a Claude Team or Enterprise organization, where an Owner controls who finds and installs it, its creator has to publish it. Members can't always do this, because an Owner sets one organization-level option that governs whether member plugins are accepted and whether they get reviewed. That option is the **Publishing** setting, with the values **Requires review**, **Open**, and **Off**.